Eleven labels per job is what a bicycle-rental company hopes to attach to its agent's work: city, station, bike number, rider tier, shift, and six more. The agent triages damage reports on Claude Managed Agents, one session per report, and the labels currently sit crammed into the session's title.

The session object has a field meant for this. `metadata` holds user-provided key-value pairs, and it is among the fields returned for a session, which frees `title` to be a human-readable name. The limit is 8 keys, so all eleven labels will not fit.

A workable design keeps the few labels the team uses most, plus the report's ID in the company's own database, where the remaining details live. `metadata` is also among the fields that a session update can override, so the labels can be revised after the session has been created.